For a bot to enter a Zoom meeting as an authenticated user through the Web SDK, its join call includes a ZAK token (Zoom Access Key) in addition to the mandatory JWT `signature`. The call also names the `sdkKey`, `meetingNumber`, `passWord` and `userName`. According to the Zoom plugin in Anthropic's knowledge-work-plugins repository, the token goes in the `zak` parameter of `ZoomMtg.join()`.

```javascript
ZoomMtg.join({
  signature: signature,
  sdkKey: clientId,
  meetingNumber: meetingNumber,
  passWord: password,
  userName: "Meeting Bot",
  zak: zakToken,
  success: (success) => console.log('Joined'),
  error: (error) => console.error(error)
});
```